An architect planning a menu-translation service for restaurants on Claude Platform on AWS is listing which resources her team must provide and which come from Anthropic. With Enterprise Frontier Safeguards (EFS, in beta), storage goes in her team's column. On Claude Platform on AWS, the customer brings the storage for all three data categories. Sealed Safety Data is prompts, responses, and model reasoning, encrypted in Anthropic's format. A Transcript is a readable copy of a prompt and response. Safety Correspondence is Safety Cases, Safety Notices, and the customer's Safety Case Responses, with no prompts or responses. Because the team stores this data itself, the data falls under the team's own access policies and audit logging.